# Worked example: fixing a bug in an aggregator of the Anthropic C# SDK

Suppose a contributor to `anthropics/anthropic-sdk-csharp` finds a bug in `MessageContentAggregator`. The repository's `CLAUDE.md` shapes the fix in four stages.

**First, find the twin.** A lot of the SDK's hand-written logic exists twice, once for the stable API and once for the beta API. The counterpart here is `BetaMessageContentAggregator`, in the same way that `AnthropicClientExtensions` is paired with `AnthropicBetaClientExtensions`. A fix usually needs applying to every copy, so the contributor reads both aggregators.

**Second, share the logic.** `CLAUDE.md` says that an internal helper beats maintaining parallel copies, and it names `StreamedToolInput`, which already serves the aggregators, as the model. The sharing stops at the logic. The contributor does not give the two public classes a common base type or unify their models, because the stable and beta public API types stay separate so that each surface can evolve independently.

**Third, place the helper.** If it is cross-cutting, it goes in the `Anthropic.Core` namespace under `src/Anthropic/Core/`, where `StreamedToolInput`, `JsonNodes` and `LazySseBody` set the precedent. If it serves a single feature, it goes in an internal sub-folder and sub-namespace beside that feature, following `Helpers/Fallbacks/*`.

**Fourth, compare with the other SDKs.** Helper shapes count as a cross-SDK matter, and matching the other SDKs is the default. One shape that `CLAUDE.md` lists is aggregation returning the non-streaming `Message` type, so the fix keeps that shape by default.